**Q: Surely a well-known public root is the safest CA to give Anthropic for our Claude Enterprise MCP tunnel? Everything already trusts it.**

It won't work: Anthropic refuses a publicly trusted root. The certificate authority (CA) for an MCP tunnel in Claude Enterprise must be a private, self-signed root, and a publicly trusted one isn't private, so it fails the type requirement. The CA must also be dedicated to the tunnel.

An intermediate CA isn't a way around this. It misses the same type requirement, although it behaves differently: it uploads without an error, and each request then fails when the tunnel has no other CA. Bring a private, self-signed root made for the tunnel instead.